# Worked example: moving a request from Claude 4.5 to a newer Claude model

A service calls a Claude 4.5 model through the Claude Messages API. It uses extended thinking, configured as `thinking: {"type": "enabled", "budget_tokens": N}`. A separate extraction call forces a named tool with `tool_choice: {"type": "tool", "name": "..."}` to get JSON back. The team retargets both calls to a Claude 4.7 or later model.

**First error.** The thinking call returns a 400 `invalid_request_error` saying that `"thinking.type.enabled" is not supported for this model`. Extended thinking is unavailable from Claude 4.7 onward, so the request moves to adaptive thinking and steers it with effort:

```json
{
  "thinking": {"type": "adaptive"},
  "output_config": {"effort": "high"}
}
```

**Rollback check.** Sending that body to the old model also fails, with `adaptive thinking is not supported on this model`. Claude 4.5 and earlier models offer extended thinking only, so the rollback path retains `"enabled"` and `budget_tokens`.

**Second error.** Suppose the target is among the models without forced tool use. The extraction call gets a 400 reading `tool_choice: type "tool" and "any" are not supported for this model.` The token counting endpoint refuses it as well. Such models take `auto` (the default) or `none`.

Because the goal was a response in a fixed JSON shape, the team uses `auto` with structured outputs. Had the concern been valid tool inputs, strict tool use would fit. Had it been getting the tool called, the approach would be asking in a `user` message and confirming the call.

**Last check.** Any Anthropic-defined tool type that the new model lacks produces a 400 containing `does not support tool types`, with the accepted types named after `Did you mean one of`.